**Q: PitchBook Premium in Claude: how many tools, and which ones handle search?**

The PitchBook Premium listing in the Claude marketplace names 23 tools, and every name begins with the prefix `pitchbook_`. Three of them are the search and profile tools:

```
pitchbook_search
pitchbook_get_profile
pitchbook_search_document_titles
```

Only `pitchbook_search` and `pitchbook_search_document_titles` have "search" in their names. The other 21, `pitchbook_get_profile` among them, start with `pitchbook_get_`. PitchBook says the integration is powered by its MCP (Model Context Protocol) server and lets PitchBook clients search and analyze firms, deals, funds and key players.